# Specification Sheet: Layout of an Earnings Update Report

The checklists in best-practices.md, from the earnings-analysis skill of the earnings-reviewer plugin in Anthropic's anthropics/financial-services repository, set counts and formatting rules for a quarterly earnings update delivered as a Word document.

| Element | Count | Required formatting |
|---|---|---|
| Pages | 8-12 | Page 1 in earnings summary format |
| Summary tables | 1-3 | Clear column headers, header row shading, source line at the bottom |
| Charts | 8-12 | "Figure X - [Title]" caption above, "Source: [Source]" line below |

The page 1 title must contain "EARNINGS UPDATE" and must not read "Initiating Coverage". It is driven by the event being reported, and the checklist's example is "Strong Q3 Results...".

Tables are summaries, not comprehensive tables. The one holding estimates sets old figures against new ones and adds a change column.

Charts are embedded throughout the document. They concentrate on quarterly trends and draw attention to changes such as beats, misses and revisions. Among chart types, the guide calls quarterly progression charts the most valuable.

Hyperlinks are labeled critical. Plain-text or raw URLs are not allowed anywhere. Each link is clickable, blue and underlined, has meaningful display text, and has been tested. SEC filings are linked to the EDGAR viewer.

The last part of the report is headed "Sources & References". All earnings materials appear there with dates, together with prior period references. Consensus data sources are listed as well, including subscription data for which no link exists.